A freelance programmer has taken a contract to put custom Zoom video calls into a language school's Flutter app. With the partner-built Zoom plugin for Claude installed, she wonders which of its parts to draw on and in what order. The plugin, found in the anthropics/knowledge-work-plugins repository on GitHub, answers this in its Flutter Video Sessions use case, the flow for custom real-time video sessions in a Flutter mobile app. That use case gives a skill chain, an ordered list of the plugin's skills to use:

1. `video-sdk/flutter`
2. `zoom-oauth`

She therefore starts with `video-sdk/flutter`, the Flutter Video SDK skill, and turns to `zoom-oauth` second.